New to the analytics team, Oluwaseun will spend much of his week finding datasets in DataHub, documenting them and watching their health. He asks a teammate for a short list of things he can type to start each task with Claude.

His teammate points him to the DataHub Skills plugin from the Claude marketplace, which provides five catalog slash commands, each typed with a leading slash:

- `/catalog-enrich` adds or updates metadata: descriptions, tags, glossary terms and ownership.
- `/catalog-lineage` explores lineage, traces data dependencies and performs impact analysis.
- `/catalog-quality` manages data quality through assertions, incidents and subscriptions.
- `/catalog-search` searches the DataHub catalog and answers questions about data.
- `/catalog-setup` sets up the DataHub connection.

To find datasets Oluwaseun uses `/catalog-search`, to document them `/catalog-enrich`, and to watch their health `/catalog-quality`.